**Q: What is `advisor_redacted_result`? It showed up where my logs used to show readable advice, right after I moved to Claude Fable 5.2.**

It is the encrypted form of advice from the advisor tool, which is in beta. With that tool, your main model (the executor) consults a second model (the advisor). A Claude Opus 4.8 executor could pair with an advisor that returned plaintext, such as Claude Opus 4.8. A Claude Fable 5.2 executor accepts only Claude Fable 5.2 or Claude Mythos 5.2 as its advisor, and both return advice as an `advisor_redacted_result` block whose text your client can't read. Choosing another advisor won't restore plaintext, because any other advisor returns a 400 error. Remove the logging or logic that depends on the advice text.